**Switching off specific models while leaving the rest available**

An administrator of Claude Desktop on 3P (third-party) may want certain models off without blocking anything else, including models that appear later. The managed-configuration key for this is `deniedModels` ("Disabled models"), a string array supported since version 20.10192.0. It wins over the picker's model list, so a denied model is unavailable even if `inferenceModels` contains it. Three places fall outside its reach: Claude Code run in a terminal, the Microsoft 365 add-in, and sub-agents on an SSH host that starts Claude Code through its own launcher.